**The "Claude's personal access token" field (Claude Tag, GitLab)**

"Claude's personal access token" is the field in Claude Tag's GitLab connector form that holds the credential from GitLab. The value to paste starts with `glpat-`. Although the label mentions a personal access token, the field is not limited to that type: project access tokens and group access tokens work in it too. A personal access token from a dedicated service account remains the recommended choice.